The `betas` argument of `client.beta.messages.create`, in the Anthropic Python SDK, carries the `interleaved-thinking-2025-05-14` beta header. Combined with manual extended thinking (`type: "enabled"`), it lets Claude Sonnet 4.6 think between tool calls, although the header is deprecated on that model. Handle the returned blocks by `block.type`. In this code, `calculator_tool` and `database_tool` are tool definitions with `name`, `description` and `input_schema`.

```python
response = client.beta.messages.create(
    model="claude-sonnet-4-6",
    max_tokens=16000,
    thinking={"type": "enabled", "budget_tokens": 10000},
    tools=[calculator_tool, database_tool],
    messages=[{"role": "user", "content": "What do 40 units of product B cost?"}],
    betas=["interleaved-thinking-2025-05-14"],
)

for block in response.content:
    match block.type:
        case "thinking":
            print(f"Thinking: {block.thinking}")
        case "tool_use":
            print(f"Tool call: {block.name}({block.input})")
        case "text":
            print(f"Response: {block.text}")
```